**Last time I built a knowledge graph I had to label data and train an NER model and a relation classifier. How much training data do I need to do it with Claude?**

None for extraction. In the Claude Cookbook knowledge graph pipeline, one structured-output call per document does the job of both a trained named-entity recognition (NER) model and a trained relation classifier. Structured outputs make Claude's response follow a schema you define, and the call returns typed entities along with subject–predicate–object triples from arbitrary text.

The schema is written in Python with Pydantic, and it is the only "training" required. The pipeline uses `claude-haiku-5-5` for these calls. A small hand-labeled gold set still has a role, but it serves to measure precision and recall, not to train anything.